**The Anthropic Ruby SDK's early API coverage: version 0.1.0-alpha.1**

The Anthropic Ruby SDK (anthropic-sdk-ruby) is the Ruby client library for the Claude API. Its alpha release 0.1.0-alpha.1, dated 2025-04-08, brought a large group of API capabilities to Ruby at once. They fall into three groups.

*Models and model behavior.* The release added claude-3.7 together with support for thinking, and it added a new Haiku model. It also added the `computer-use-2024-10-22` beta, which was a beta feature identified by that dated name. Support for disabling tool calls arrived in the same version.

*Documents and inputs.* Version 0.1.0-alpha.1 added PDF support, citations, and message token counting. It also introduced URL source blocks, which let an image or a PDF be given to the API as a URL.

*Batch processing.* The Message Batches API became available from Ruby in this release, and the message batch delete endpoint was included with it.

These additions came with a platform requirement. The release raised the minimum supported Ruby version to 3.1 and listed the change as breaking. Ruby 3.1 was chosen as the oldest version that had not reached end of life (EOL) at that time. A project on an older Ruby therefore fell below the supported minimum for 0.1.0-alpha.1 and needed a newer interpreter to be on a supported setup.

The version label matters when reading this history. 0.1.0-alpha.1 was an alpha, and beta releases such as 0.1.0-beta.2 (2025-04-09) and 0.1.0-beta.7 (2025-05-15) followed it before version 1.1.0 on 2025-05-22.